**I spotted a `claude` process running from a folder called `claude-code-fixed` on one of our Macs. I expected `claude-code`. What is that?**

That's a copy of the agent helper, the signed binary that Claude Desktop on third-party (3P) uses to run chats, tasks, and Code sessions. On macOS, a Code session can launch the helper from this second location:

```
~/Library/Application Support/Claude-3p/claude-code-fixed/<a or b>/claude.app/Contents/MacOS/claude
```

Unlike the regular `claude-code` path, this one doesn't change when the helper updates. Thanks to the stable path, macOS doesn't prompt the user to approve screen capture again after every update.